A token estimate for the next worklist item, drawn from the baseline by `estimate.py` and placed beside what the run just completed used, is part of what the person sees after a subagent has been converted into a tool. It comes with a proposed action and the reason for it: keep the change, fix it, revert it, or run more reps if the eval result is unclear. These items make up the Recommend part of the check-in that ends step 4 of the skill in Anthropic's single-agent-loop-kit.